Code that builds authorization requests for several Claude OAuth uses may add parameters that sign-in never reads. When the request is for signing in with Claude, which is in beta, three of them should be dropped because sign-in doesn't use them: `connection_type`, `connection_auth_target` and `user_profile_id`. Parameters such as the required `scope` and the recommended `nonce` stay in the request.